Precedence among system instructions in the Claude Messages API follows position. On models that support mid-conversation system messages (entries in `messages` with `"role": "system"`), such as Claude Opus 5.6, two rules settle conflicts. First, a later system message wins over an earlier one. Second, a mid-conversation system message wins over the top-level `system` field, but only for the turns that come after it. If `system` asks for brief answers and a later system message asks for detailed ones, the turns after that message follow the request for detail.